Generation requests written for 0.x of the `anthropic` Python SDK can rely on two things that 1.x no longer offers. One is a whole API, recognizable by four strings:

```
completions.create
HUMAN_PROMPT
AI_PROMPT
max_tokens_to_sample
```

That is the Text Completions API. The other is a trio of options that tune sampling: `temperature`, `top_p` and `top_k`. Since those names may appear in code with no link to Claude, only the occurrences that reach Anthropic SDK calls are part of the upgrade.